To decide which citations in a gap analysis to check first, a lawyer can read the source tag attached to each one. A tag like `[EUR-Lex]` or `[web search — verify]` records the citation's origin, and those tagged `verify` go first because their fabrication risk is higher. This ordering, along with the note that sanctions have resulted from fabricated or misquoted citations in filed materials, appears in the cite-check warning of reg-gap-analysis, a skill in the ai-governance-legal plugin of Anthropic's claude-for-legal repository.